While tidying an old shell script, Gustavo notices a beta header on the call that lists where his company's Plugins live. He wants to delete the line but is unsure whether the request will still work.

The call is List Plugin Marketplaces in the Claude API, `GET /v1/organizations/plugin_marketplaces`. It accepts the `anthropic-beta: ce-plugins-2026-09-01` header but does not require it. There is one condition: a request without that header must send `anthropic-version`. Gustavo can drop the beta line provided the version header is present:

```bash
curl https://api.anthropic.com/v1/organizations/plugin_marketplaces \
    -H 'anthropic-version: 2026-10-21' \
    -H "Authorization: Bearer $ANTHROPIC_API_KEY"
```

Leaving the beta header in place is also valid. The endpoint is part of the Plugins API, which only Claude Enterprise organizations can use. Claude Platform (Claude Console) organizations and organizations with HIPAA readiness enabled do not have it.